Some HTTP configuration survives the Anthropic Python SDK's upgrade from `0.x` to v1 with no edit at all, even though v1 replaced `httpx` with `httpx2`. Names imported from the `anthropic` package itself already refer to `httpx2`. This holds for four re-exports: `anthropic.Timeout`, `anthropic.DefaultHttpxClient`, `anthropic.DefaultAsyncHttpxClient` and `anthropic.DefaultAioHttpClient`. An import such as this one stays valid:

```python
from anthropic import Anthropic, DefaultHttpxClient
```